More than 60 languages are available as targets when a user asks Claude to translate a video's subtitles, according to a listing in the Claude marketplace. The same plugin can also put captions on any video in the first place. It is Descript, the video and podcast editor that users direct from within Claude.